Designing a database table for her travel-planning app, Aiko needs to know what comes back when she starts an agent session and how wide the ID column must be.

The beta Create Session endpoint for Claude Managed Agents on Amazon Bedrock, `POST /anthropic/v1/sessions`, returns a `BetaManagedAgentsBedrockSession` object with `type: "session"`. Its `id` begins with `sesn_` and is at most 64 characters, which settles the column width.

Other fields include `agent`, `archived_at`, `budget`, `created_at`, `created_by`, `environment_id`, `metadata`, `outcome_evaluations`, `resource_arn` and `resources`. Aiko makes several columns nullable. `archived_at` is null if the session is not archived, and `created_by`, the caller that created the session, is null when no creator was recorded. Both `created_at` and `archived_at` use the date-time format.